Messages sent by other sessions no longer jump ahead of the prompt in one kind of session in the Claude Agent SDK for TypeScript. Version 0.3.347 moved their delivery to the point after the first turn has begun. The sessions affected by this ordering change are claimed sessions that came from `prewarm()`.